**MGT Quoting: An Overview**

MGT Quoting is a plugin in the Claude marketplace for licensed insurance agents. It lets an agent quote MGT small-business commercial insurance without leaving Claude. The listing restricts it to licensed insurance professionals and states that the quoting output is not insurance advice.

Work in the plugin starts from ordinary language. An agent describes the business to be insured, and Claude classifies it, checks it against MGT's appetite, and builds the quote together with the agent. In insurance, appetite refers to the kinds of business an insurer is willing to cover. According to the marketplace listing, the plugin covers all products that the agent can quote through the MGT platform.

Access depends on an existing relationship with MGT. The agent needs an MGT agency account, and that account must have quoting access. Sign-in uses the MGT credentials the agent already holds.

The plugin's role ends at the quote. Claude doesn't bind coverage, which means putting a policy into force, and it doesn't take payment. Each quote that comes out of a conversation also remains subject to MGT underwriting review. An agent who has described a business, seen it classified, and finished building the quote with Claude therefore holds a quote that MGT can still review, and no coverage has been bound through Claude.